A blocklist, meaning a list of commands that are refused while all others run, is not sufficient protection for the Claude API's bash tool (`bash_20250124`). The commands that Claude sends are untrusted model output and are executed by the developer's code. That code needs an allowlist that names the permitted executables. It must also reject the shell operators `&&`, `|`, `;`, `` ` `` and `$()`.